# How to prepare an AWS account for EFS customer-owned storage

These steps precede deployment of an Amazon S3 bucket for Enterprise Frontier Safeguards (EFS), the Claude Platform beta whose customer-owned storage keeps Sealed Safety Data in your cloud account.

1. **Ask about organization policies early.** Another team often makes the change. The question is whether a resource control policy (RCP) denies AWS STS actions to principals outside the organization. For accounts made with **Sign up for AWS (new)** the answer is yes: the AWS-managed `ManagedAccountResourceControlPolicy` contains `DenyAnyoneOutsideMyOrgAndAWS`. Under such an RCP, Anthropic's account `804820989669` needs an exception.

2. **Include the second account if it applies.** When a workspace uses a customer-managed encryption key in AWS KMS and the statement denies KMS actions, exempt `915198916910` too, because Anthropic calls that key from there.

3. **Fix the region.** Use `us-east-1` (recommended), `us-east-2`, `us-west-2`, `eu-central-1`, `eu-west-1`, `ap-northeast-1`, or `ap-southeast-2` for both bucket and key. You can't move the bucket later. The region sets only where objects are stored, and has no bearing on where inference runs or where Anthropic processes data.

4. **Choose tooling.** You need a bucket, a KMS key, and IAM roles. A single CloudFormation or Terraform file creates the set. With other tooling you create each one.

5. **Separate deployments.** An account may host multiple buckets, including for different Anthropic organizations. Give each organization its own bucket and key, and give each bucket its own stack or Terraform folder.

6. **Check role names.** The bucket policy refuses roles named with the `anthropic-efs-` prefix unless they belong to this setup, so keep that string out of your roles' names and paths, the deploying role included.